**If I pause an agent on our self-hosted Managed Agents server, can I get its files back after I unpause?**

That depends on whether each session has a `/workspace` volume. On a self-hosted Claude Managed Agents server, a pause ends the sandboxes of the agent's sessions, including idle ones. The sandbox is the container or pod where the agent's commands run. A session with no `/workspace` volume keeps its files only in that sandbox, so they disappear when it ends. Unpausing won't restore them, and it won't restore the sandbox's processes or logs either. The same goes for files stored outside `/workspace` in a session that does have the volume. If you need those files, copy them out of the running container or pod while it still exists.